Requiring specific approvals before a pull request merges is a job for GitHub branch protection, and a team using Claude Ship should configure it for that purpose. The agent in Claude Ship that pushes fixes, PR Steward (public beta, Team and Enterprise plans), commits changes for review feedback and failing checks, but by design it neither gives approvals nor performs merges. Branch protection is how the team makes sure the approvals it wants come first.